**The `email` scope and what the `email` claim can contain**

The `email` scope, when included in an authorization request for signing in with Claude (a Beta Service), adds an `email` claim to the ID token. Without the scope there is no such claim. Its value is the address on the person's Claude account, which can be an Apple relay address on `privaterelay.appleid.com` or `private.icloud.com`. Messages sent to a relay address might not arrive, so the app should ask the person for a contact address.